Section 7 of `FDA-Clinical-Protocol-Template.md`, the protocol template in the clinical-trial-protocol skill of Anthropic's anthropics/healthcare repository, is titled Study Intervention Discontinuation and Participant Discontinuation/Withdrawal. It has three subsections: 7.1 Discontinuation of Study Intervention, 7.2 Participant Discontinuation/Withdrawal from the Study, and 7.3 Lost to Follow-Up. The template uses "study intervention" for the drug, biologic or device in the trial.